**Removing an extra line from refusal messages**

A translation agency's screening server already writes complete refusals, each naming the project lead to ask. Translators nevertheless see a further line sending them to their administrators, and nobody at the agency wrote it.

That line comes from Inference hooks, the Claude Enterprise feature that lets an organization's AI security server allow or deny requests before Claude processes them. When **Custom blocked prompt message** has no text configured, a built-in default is appended to the error, directing the user to contact their administrators. An empty setting therefore still produces a message.

The developer has two options on the Inference hooks settings page. She can enter custom text of up to 500 characters in place of the default. She can also switch the appended message off entirely, and translators will then see only the server's `deny_reason`.